Delivery sequence for Claude Managed Agents webhooks is not evidence of what happened first. A `.deleted` event can reach the endpoint before the `.archived` event for the same resource, and `session.status_idled` can show up ahead of `session.outcome_evaluation_ended`. Application state should come from the resource that the handler fetches. With the Python SDK, where `event` is the result of `client.beta.webhooks.unwrap()`:

```python
data = event.data
if data.type == "session.status_idled":
    session = client.beta.sessions.retrieve(data.session_id)
```